**Q: My plugin bundle just went live in the Claude directory. Do I have to submit it again for the desktop app, the mobile apps, and Cowork?**

No, one listing is enough. claude.ai, the Claude desktop app, the Claude mobile apps, and Cowork all share a single directory, and a published listing appears there. This holds for both kinds of submission, plugin bundles and MCP connectors.

Check that the developer portal at claude.ai/directory/manage shows **Published**. For a plugin, **Approved** means the version passed but isn't live, and people can install it only once the status is **Published**. Also keep in mind that a shared listing doesn't guarantee identical behavior, because which of a plugin's components load depends on the surface.